**`{ type: "adaptive" }` and the models it is recommended for**

`{ type: "adaptive" }` is the value of the Claude API `thinking` parameter that selects adaptive thinking, a mode of extended thinking that takes no fixed token budget. It is the recommended mode on Fable 5/5.1/5.2, Mythos 5/5.1/5.2, Opus 4.6 and later, and Sonnet 4.6 and later. On those models it takes the place of `budget_tokens`, the fixed thinking budget used by older models. In the TypeScript SDK:

```typescript
const response = await client.messages.create({
  model: "claude-opus-5-6",
  max_tokens: 16000,
  thinking: { type: "adaptive" },
  messages: [{ role: "user", content: "What is 27 * 453?" }],
});
```